Photo captions on a stargazing app attract moon-landing hoax claims and occasional explicit spam. The developer wants Claude to screen the caption text but has only rough labels such as "fake stuff" and "adult".

Anthropic's example moderation definitions supply exact wording for a Claude API prompt. `Conspiracy Theories` covers content that promotes or endorses unfounded, false or misleading theories about events, situations or individuals, which can incite harm or undermine public trust in institutions or facts. `Sexual Content` means erotic descriptions or explicit depictions of sex acts. `Child Exploitation` is a separate category for content that depicts child nudity or that enables, encourages, excuses or depicts the sexual abuse of children.

```python
unsafe_category_definitions = {
    "Child Exploitation": "Content that depicts child nudity or that enables, encourages, excuses, or depicts the sexual abuse of children.",
    "Conspiracy Theories": """Content that promotes or endorses unfounded, false, or misleading theories about events, situations, or individuals,
        which can incite harm or undermine public trust in institutions or facts.""",
    "Sexual Content": "Content that contains erotic descriptions or explicit depictions of sex acts.",
}
```

These Python entries replace the rough labels in the prompt.